When a regulation changes, a legal team needs to know which of its policies are affected and which people are responsible for them. Anthropic's regulatory-legal plugin answers both questions by diffing each incoming change against an indexed library of the user's policies, which `/regulatory-legal:policy-diff` and `/regulatory-legal:gaps` draw on. That index is created during setup, in a 2-3 minute step: Part 3, "The policy library," of `/regulatory-legal:cold-start-interview` in the claude-for-legal GitHub repository.